**`.stats.yml` and feature branches**

`.stats.yml` is a generator-owned file in the anthropic-sdk-python repository, where most of the Anthropic SDK for Python is generated from the OpenAPI spec. The repository's CLAUDE.md tells contributors not to commit it, or any other generator-owned file, from a feature branch. The reason given is that such files conflict with the next codegen push, which is the next delivery of output from the code generator.